Research and improvements are among the purposes for which Anthropic may use what a person says in an interview, along with that person's account information. The interviews in question are run through Anthropic Interviewer, the survey tool on Anthropic's consumer Claude products, and this use is part of the terms for any session finished on September 29, 2026 or later.